**A colleague told me that in Zoom's Virtual Agent sample apps the support handoff stays entirely on the web side and the native app never hears about it. Is she right?**

She is mistaken. The event is called `support_handoff`, and the samples forward it from JavaScript to native code. That finding comes from the virtual-agent skill of the partner-built Zoom plugin for Claude, whose samples validation examined zoom/virtual-assistant-android-sample and zoom/virtual-assistant-iOS-sample and listed `support_handoff` forwarding among the confirmed patterns. The direction is JavaScript to native, so the Android or iOS app does receive the event. The latest commits the skill observed in both sample repositories were dated 2024-10-16.